# A conversation about shrinking request bodies

Two engineers are discussing a coding agent that runs on `claude-opus-5-6` through the Claude Messages API, with threshold compaction (beta `compact-2026-01-12`, edit type `compact_20260112`) summarizing its older context.

**Ines:** Our history now holds three `compaction` blocks. Which one is the model working from?

**Tomas:** The third. Long conversations can compact repeatedly, and the newest block reflects the final prompt. Its summary takes the place of what precedes it.

**Ines:** Then I could delete everything ahead of that block.

**Tomas:** That is one of two supported options. The API ignores content blocks before a `compaction` block, so we can leave the old messages in and let it remove them, or cut them ourselves and send from the block onward.

**Ines:** Any reason not to cut?

**Tomas:** Two. We use async tools, and a call can still be running at the point where the block sits. With async tools, keeping the originals is the only choice that is always safe.

**Ines:** And the second?

**Tomas:** A block can come back with `content` set to `null` because no summary was generated. The API ignores it, nothing is compacted, and those old messages are still the conversation.

**Ines:** If we keep everything, does the earlier reasoning stay available?

**Tomas:** No. Thinking blocks from before a `compaction` block are not carried forward, so the summary is all the model has of that work. If we write our own `instructions`, we must spell out what the summary has to retain. With custom instructions, Claude Opus 5.6 also summarizes from the visible conversation alone, so details found only in thinking would miss the summary. If we need those, we stay on the default prompt.